`gateway.config.routes` maps route names to the URLs of upstream MCP servers in the Anthropic Helm chart for MCP tunnels (version 2.1.0, research preview on Claude Platform).

```yaml
gateway:
  config:
    routes:
      docs: http://docs-mcp.internal:8080
      search: http://search-mcp.internal:8080
```

With these entries, Claude reaches the servers at `docs.<your-tunnel-domain>` and `search.<your-tunnel-domain>`. Some managed Kubernetes distributions allocate the Service CIDR outside the standard private ranges. On those clusters, routes that target in-cluster Services also need `gateway.config.upstream.allowed_ips`.